**`estrg_` IDs and bucket ARNs for Workspace External Storage**

An External Storage is normally identified by a string beginning with `estrg_`. The exception arises through Claude Platform on AWS: when the storage's `provider_config.type` is `aws`, the identifier is the bucket ARN, `arn:<partition>:s3:::<bucket_name>`, with `<partition>` taken from the bucket's region. Either identifier goes in `external_storage_id`, next to `type: "external"`, in a storage setting of `inference_data_privacy`. That parameter of the beta Create Workspace endpoint needs the `efs-2026-10-01` beta header value.

```json
{"type": "external", "external_storage_id": "arn:<partition>:s3:::<bucket_name>"}
```